Up to two years of transactions are visible to Claude for each connected account, along with balances and credit limits. The other details it sees are the name of the bank plus the account's name, its type, and its last four digits. Anthropic states that only accounts the user has chosen to connect are covered by this access in Personal Finance in Claude.